**I read that Haiku and Sonnet scored slightly higher on GPQA Diamond with an Opus advisor attached. That proves the advice helped, doesn't it?**

It doesn't, because no advice was ever given. An advisor is a second model that the working model, the executor, can consult through the advisor tool. In Anthropic's October 7, 2026 runs on the 198-question GPQA Diamond subset, two per configuration at default effort, Claude Haiku 5.5 and Claude Sonnet 5.5 each had a Claude Opus 5.5 advisor but no prompt asking for consultations. Neither executor called the advisor on any question. The pairings scored 0.5 points (Claude Haiku 5.5) and 1.0 points (Claude Sonnet 5.5) above the executor alone, both within run-to-run noise. Check whether the advisor was actually called before crediting it.